# Questions about errors and violation reports in sandboxed Agent SDK runs

**Why do sandboxed examples for the TypeScript Agent SDK wrap `query()` in try/catch?**

A single-shot `query()` throws after it yields an error result, for instance when the sandbox can't start. The usual build-and-test pattern handles that:

```typescript
import { query } from "@anthropic-ai/claude-agent-sdk";

try {
  for await (const message of query({
    prompt: "Build and test my project",
    options: {
      sandbox: {
        enabled: true,
        autoAllowBashIfSandboxed: true,
        network: { allowLocalBinding: true }
      }
    }
  })) {
    if ("result" in message) console.log(message.result);
  }
} catch (error) {
  console.log(`Session ended with an error: ${error}`);
}
```

**Can the catch block tell failures apart by class?**

Only aborts have a class. The typed API of `@anthropic-ai/claude-agent-sdk` contains one error class, declared as `class AbortError extends Error {}` and used for abort operations. If the Claude Code process exits or never launches, the message iteration rejects with an error that has no SDK class.

**How do I identify those other failures?**

Read the error message. The SDK's troubleshooting guide is keyed by message and gives a cause and a fix for each one.

**The sandbox's violation report repeats an entry I already understand. Can I hide it?**

Yes, with `ignoreViolations` in the `sandbox` option. Its type is `Record<string, string[]>`, and it is `undefined` by default. Each key matches part of a command, or every command when the key is `*`. Each value lists text to look for in a violation line. Passing `{ "*": ['/etc/hosts'] }` removes violations mentioning `/etc/hosts` from the report.